**Q: I'm new to this and don't really write JavaScript. How do I get a mod for Claude Code?**

A mod is a plugin that changes how Claude Code looks and behaves, and there are three routes to one:

1. **Use one you already have.** Some of Claude Code's own features are mods, such as `/diff`.
2. **Make one.** Describe what you want in a Claude Code session, and Claude writes the mod. You can also write one yourself, which is a way to learn how a mod's JavaScript or TypeScript code works.
3. **Install one.** Mods install as plugins from a marketplace, and Anthropic shares sample mods to try.

A mod runs with your permissions, so install only from authors and marketplaces you trust.